Before his team installs anything, an operations lead at a digital agency likes to know who built it and where it sits in the catalog. A colleague has sent him the link to an advertising analytics plugin, and he wants to see whether anyone has confirmed the identity of the maker.

The Claude marketplace listing for Adspirer Marketing Analytics answers both points. It shows "Made by Adspirer" and the developer tier "Verified". The marketplace explains the tier in one sentence: "Verified plugins come from developers whose identity Anthropic has verified." So the label tells him that Anthropic has verified the identity of Adspirer as the developer. For finding the plugin again, the listing files it under three categories: Marketing, APIs and Websites.